**We suspended a customer's account, so shouldn't their user profile's `enforcement_status` change too? Can I sync the two?**

They are separate fields with separate owners. On a Claude Platform user profile, `external_user_details.account_status` records your own decision about the end customer's account, and you set it through an update, for example to `suspended`. `enforcement_status` summarizes the restrictions and bans that Anthropic has open on the profile, and `enforcement_actions` lists them.

Anthropic sets both enforcement fields. If a create or update request includes either `enforcement_status` or `enforcement_actions`, the API returns a `400`. Watch for this if your code retrieves a profile and sends its fields back in an update: strip those two out first.